**Effort: model coverage, ZDR and HIPAA readiness**

Effort is the Claude Platform feature for trading response thoroughness against token efficiency. It is not universal: only select models offer it, among them Claude Opus 5.6, Claude Sonnet 5.6 and Claude Haiku 5.5. The feature is eligible for zero data retention (ZDR), subject to restrictions that apply to Covered Models. It is eligible for HIPAA readiness as well.